**Q: I gather Amira picks its coaching on the spot as the child reads. Is that correct?**

A: Yes, according to Anthropic's customer case study on Amira Learning. With Claude's assistance, Amira, the company's AI reading tutor, decides in the moment how to coach a student, and it provides hundreds of science-based interventions that support reading growth. The case study also says Amira implements voice-based AI dialogues and comprehension conversations for elementary students, so children talk with it aloud about what they have read.